A developer who reaches Claude through Google Cloud's Google managed offering and wants to know a prompt's token count before creating a Message should not append `/v1/messages/count_tokens` to the host. That path belongs to the Claude API's beta token counting operation. On the Google managed platform, the request goes to `aiplatform.googleapis.com`, under the project, location and Anthropic publisher segments, and the URL ends in `count-tokens:rawPredict`:

```bash
curl https://aiplatform.googleapis.com/v1/projects/$ANTHROPIC_VERTEX_PROJECT_ID/locations/global/publishers/anthropic/models/count-tokens:rawPredict \
    -H 'Content-Type: application/json' \
    -H "Authorization: Bearer $(gcloud auth application-default print-access-token)" \
    -d '{"anthropic_version": "2026-10-21", "model": "claude-opus-5-5", "messages": [{"content": "Hello, world", "role": "user"}]}'
```